# Making a managed model allowlist cover Claude Code's Default model

An administrator who manages an `availableModels` allowlist for Claude Code may want it to govern the Default model too, and to keep individual users and projects from adding models to it. Version 2.1.175, released June 12, 2026, provided both controls. A Default choice that pointed at a disallowed model switched to the first model the list allowed, and a managed list could not be expanded from user or project settings. Both behaviors depend on enabling the managed setting `enforceAvailableModels`.